By default, chats, tasks, and Code sessions in Claude Desktop on third-party (3P) remain on the device until the user deletes them, with incognito chats as the exception. An administrator who wants idle sessions removed picks a period between 1 and 3650 days for each kind separately, and any kind without a period stays until the user deletes it. Chats use `chatSessionRetentionDays`, Code sessions use `codeSessionRetentionDays`, and tasks use `taskSessionRetentionDays`. The task key's earlier name, `coworkSessionRetentionDays`, is the one to set on a Claude apps gateway or on versions before Claude Desktop 19.28495.0.